# Worked example: reading an `org_workspace_policy_updated` activity

An administrator wants to see how the organization's Workspace Policy looked after its latest update, and queries the Claude Compliance API activity feed:

```
GET /v1/compliance/activities?activity_types[]=org_workspace_policy_updated
```

One item in the response's `data` array looks like this, trimmed to the policy members and with placeholders for the IDs:

```json
{
  "type": "org_workspace_policy_updated",
  "external_key": {
    "type": "required_specific",
    "external_key_ids": ["<tagged key ID A>", "<tagged key ID B>"]
  },
  "human_review": {
    "type": "optional",
    "default": "enabled"
  },
  "safeguards_storage": {
    "type": "required_specific",
    "external_storage_ids": ["<tagged storage ID>"]
  }
}
```

**Step 1: the time frame.** Every member shows the policy after the update, so these are the resulting rules.

**Step 2: keys.** A Workspace that retains inference data must use a listed customer-managed key or one bound to its user profile. `external_key_ids` gives, in order, the tagged IDs of the usable keys that are not bound to a user profile: A, then B.

**Step 3: human review.** The type is `optional`, so review may be on or off. The `default` of `"enabled"` is the policy's default human review setting; it neither restricts nor changes any Workspace. The other possible values are `"disabled"` and `"unspecified"`.

**Step 4: safeguards data.** A Workspace retaining inference data must keep this data in listed External Storage or in storage bound to its user profile. The ordered `external_storage_ids` array names the permitted storage that has no user-profile binding.

**Step 5: the missing member.** The fourth member, `transcripts_storage`, does not appear. Each of the four is included only when the organization is enabled for it, so an organization not enabled for this one will not see it.